An infrastructure contractor, Dele, inherited a client's Claude API setup. One federation rule needs changing, he has its ID, and out of REST habit he is about to try PUT or PATCH.

The Claude API updates a federation rule with POST, sent to the same path that is used to read it. Retrieval uses GET:

```
GET  /v1/organizations/federation_rules/{federation_rule_id}
POST /v1/organizations/federation_rules/{federation_rule_id}
```

Dele substitutes the rule's ID for `{federation_rule_id}`, fetches the rule with GET to see its current state, and then sends his change with POST to that identical address. Reading and updating share one authentication requirement: an OAuth access token scoped `org:admin`. He can get it by running `ant auth login --scope org:admin` or through a workload identity federation rule. The client's Admin API key is not accepted for either call.